**Q: I made a typo in a hostname in the self-hosted Agent Proxy's secrets file. I assumed the proxy watches that file and reloads it. Is editing enough?**

No. The proxy reads the secrets file only at start, so adding or fixing an entry takes a restart. On a Linux VM, install the new file and restart the service:

```bash
sudo install -m 640 -o root -g agent-proxy secrets.yaml /etc/agent-proxy/secrets.yaml
sudo systemctl restart agent-proxy
```

In Kubernetes, replace the ConfigMap that holds the file, run `kubectl rollout restart` on the proxy's Deployment, and wait for the rollout.

Check right away that `/readyz` answers 200. A file that doesn't parse stops the proxy from starting, and a long outage can end running runners.